**Q: Our system prompt is huge and never changes, and I hate having Claude reprocess it on each call. What does the caching syntax look like for it?**

Write the system prompt as a list containing a text block, and give that block a `cache_control` field. In Python:

```python
system = [
  {
    "type": "text",
    "text": "You are a senior software...",
    "cache_control": {"type": "ephemeral"}
  }
]
```

The `cache_control` entry is a cache breakpoint, which tells Claude to cache its work on everything up to that point. The first request writes to the cache, and follow-ups read from it as long as the content up to and including that block is identical. Since tools come before the system prompt, any tool definitions must stay the same as well.